A design studio finishes a project with an outside illustrator. The studio's operations lead wants to see who is working on the project's recorded walkthrough video in Zoom, and then take the illustrator off it.

The Zoom Clips API calls these people collaborators and handles both steps on a single path with two methods, according to the Clips reference in the partner-built Zoom plugin for Claude:

```
GET    /clips/{clipId}/collaborators   GetClipCollaborators
DELETE /clips/{clipId}/collaborators   DeleteCollaborator
```

The GET request gets the collaborators of a clip, and the DELETE request removes the collaborator from a clip. The two are filed under different tags: `GetClipCollaborators` is under Clips, and `DeleteCollaborator` is the only operation under Collaborator. Because the reference is an endpoint inventory without scope names, the exact scopes for each operation should be checked on its Zoom API Hub operation page.